Three results show that the basics of a macOS Zoom Video SDK integration are working: a token is issued and the join flow completes once from end to end, publishing and subscribing to audio and video produces the callbacks that were expected, and a leave followed by a rejoin leaks no listener or stream state. The Zoom plugin for Claude, hosted in Anthropic's knowledge-work-plugins repository, lists these tests as the Quick Probes of its Video SDK macOS runbook.